A ski resort's guest-help bot sends its trail-map PDF to Claude at startup and throws away the result of the upload call. Now the developer wants to check on that map later and retire it when the lifts close, and he wonders what to keep.

He should keep the `id`. In the Claude Files API's TypeScript SDK, `client.files.upload()` returns an object whose `id`, a string such as `file_011CNha8iCJcU1wXNR6q4V8w`, is the handle for per-file methods like `retrieveMetadata` and `delete`.

```typescript
import Anthropic, { toFile } from "@anthropic-ai/sdk";
import fs from "fs";

const client = new Anthropic();

const uploaded = await client.files.upload({
  file: await toFile(fs.createReadStream("trail-map.pdf"), undefined, {
    type: "application/pdf",
  }),
});

const meta = await client.files.retrieveMetadata(uploaded.id);
await client.files.delete(uploaded.id);
```

Saving `uploaded.id` in the bot's database makes those later calls possible. This takes SDK 0.119.0 or later, with no beta header, and doesn't work on Amazon Bedrock or Google Vertex AI.